**Can I get close to a top Claude model's quality without paying for it to do the whole job?**

Anthropic's advisor strategy is aimed at this. A faster, lower-cost worker model, also called the executor, does the task and calls a more intelligent model to check its plan and evaluate its work. The executor is coached only when needed.

Anthropic reported one result in its July 24, 2026 article on model selection. On SWE-bench Pro, Sonnet 5 with a Fable 5 advisor scored within 10% of Fable 5's score, at 63% of the price of using Fable 5 for the whole task.